**Q: I call the CLAUDE function from cells. Where do API parameters go, and can one cell use its own key?**

API parameters go in as additional arguments after the prompt and the model. The order is the prompt, then the model, then any parameters. For the key, yes: you can pass an API key for a specific cell using "api_key".

This describes the cell-based CLAUDE function as of the Claude Cookbook's Retrieval Augmented Generation guide (July 2, 2024). Its evaluation treated both methods as essential, and the judge, Claude 3.5 Sonnet, marked an answer incorrect because it covered the additional arguments but left out "api_key".